Hana is writing the code that carries out on-screen actions for a museum's ticket kiosk tests. She knows how to handle an ordinary click that comes with a position, but she wonders what should happen when no position is given. The Claude API's beta Messages reference answers this under the computer toolset's `left_click` action. Its block type is `BetaComputerLeftClickToolUseBlock`, with `name: "left_click"` and `toolset_name: "computer"`, and its input type is `BetaComputerLeftClickInput`. The action clicks the left mouse button at the specified (x, y) pixel coordinate. If `coordinate` is omitted, it clicks at the current cursor position. Hana's handler therefore needs two paths: click at the given pixel when `coordinate` is present, and click wherever the pointer already sits when it is absent.